`CLAUDE_CODE_OAUTH_TOKEN` is the OAuth access token the child process uses for model inference in a Claude Code self-hosted session (Team and Enterprise public beta). It lasts about 30 minutes. The runner re-mints it before expiry and delivers it over the child's stdin, so a wrapper that doesn't keep stdin attached sees only the initial value. Don't rely on your organization's IP allowlist to bound its use. A leaked token stays usable for roughly 30 minutes, so don't log it, write it to disk, or forward it outside the session container. Behind a self-hosted Agent Proxy it's a proxy-only token, unless the runner registers directly.